**One turn, traced: what a Go client sees on a Claude Managed Agents stream**

Claude Managed Agents is reached through `client.Beta` in the Anthropic Go SDK. This trace follows an example turn in which the agent is asked to summarize a README and one tool call needs approval.

*Setup.* The client calls `client.Beta.Sessions.Events.StreamEvents`, defers `stream.Close()`, and only then posts the user message with `client.Beta.Sessions.Events.Send`. A stream carries nothing that happened before it opened, so the open has to come first. The `stream.Next()` loop follows, and `stream.Err()` is checked once the loop ends.

| What arrives | What the client does |
|---|---|
| `anthropic.BetaManagedAgentsAgentMessageEvent` | Prints `block.Text` for every block in `event.Content` |
| `anthropic.BetaManagedAgentsAgentToolUseEvent` | Prints `event.Name`, the name of the tool |
| An event whose `EvaluatedPermission` is `anthropic.BetaManagedAgentsAgentEvaluatedPermissionAsk` | Sends an allow or deny confirmation |
| `anthropic.BetaManagedAgentsSessionStatusIdleEvent` with `StopReason.Type` of `"requires_action"` | Keeps reading |
| More message events | Prints their text |
| The idle event with any other `StopReason.Type` | Leaves the loop |

The third row is a paused tool call. A call pauses under `always_ask`, and also under `auto` when no determination was reached. The `Ask` value is the same for both, so one check covers them.

Rows four and six have the same event type and opposite meanings. With `"requires_action"` the session is idle because it is waiting on the client, and the turn is still unfinished. Any other stop reason ends the loop:

```go
case anthropic.BetaManagedAgentsSessionStatusIdleEvent:
    if event.StopReason.Type != "requires_action" {
        break events // events labels the for loop
    }
case anthropic.BetaManagedAgentsSessionStatusTerminatedEvent:
    break events
```

The terminated event did not occur in this trace. It is the only other event that ends the loop, and it needs no extra condition.